# Design note: what may follow a tool result on Claude Sonnet 5.5 and Claude Haiku 5.5

Tool results are a route for prompt injection, meaning instructions planted in content that an agent reads. Claude Sonnet 5.5 and Claude Haiku 5.5 are trained to resist injection by that route, and the training has a side effect for harness authors: a system message sitting immediately after a tool result can be judged untrusted and ignored. Our Claude API harness therefore uses this order:

```
assistant: tool_use (one or more)
user:      tool_result ... last tool_result, then a text block with the user's words
system:    harness notice, if one is due
```

**User speech** is relayed in the `text` block, never as a system message.

**Harness notices** such as reminders get a mid-conversation system message to themselves after that `user` message. A notice and the user's words do not share a block.

**Frequency** is limited on Claude Sonnet 5.5, which can tune out our instructions and reminders when one trails every tool result. We do not send one per result.

**Thinking is unaffected.** The preserved-thinking check fails replayed `thinking` blocks when earlier conversation has been edited. Both placements append and edit nothing.

**When a result is found to be poisoned**, we do edit. The content is replaced with a short note, and the `tool_result` block is retained because its `tool_use` cannot go without one. All `thinking` and `redacted_thinking` blocks after the text's first appearance are deleted. An operator then goes through the tool calls made since that result and undoes those that require it.